A greenhouse climate-control app needs a grower's yes or no before its agents take certain actions, with one answer per request and a refusal when nobody is on shift. In Claude Managed Agents (beta), a call paused for approval has `evaluated_permission` equal to `"ask"`, and subagents' paused calls are cross-posted to the primary thread. One Python handler on the session stream covers them:

```python
# in the stream loop, for each tool-use event
if event.evaluated_permission == "ask" and event.id not in confirmed:
    confirmation = {
        "type": "user.tool_confirmation",
        "tool_use_id": event.id,
        "result": "allow" if approve(event) else "deny",
    }
    client.beta.sessions.events.send(session.id, events=[confirmation])
    confirmed.add(event.id)
```

`confirmed` is a set of the IDs already confirmed in this session, so no call is answered twice. The developer writes `approve()`. It asks a person or applies the app's own rule, and it denies when unattended.